Marta writes backend services for a freight company, and her manager wants Claude connected to the team's workflows. She has never set this up and wants a structured course rather than scattered blog posts.

Anthropic publishes such a course in its anthropics/courses GitHub repository, in the `tool_use` folder. It is a tutorial on tool use made up of six lessons. Anthropic describes it as comprehensive and says that across those lessons a learner picks up everything needed to implement tool use successfully in workflows with Claude.

To begin, Marta opens `tool_use/README.md` in the repository, which holds the welcome text and the table of contents. The repository's main README lists Tool use as the fifth of five courses. It also notes that the courses often favor Claude 3 Haiku, Anthropic's lowest-cost model according to that README, to keep API costs down for students, and that other Claude models can be used instead.